`consensus.csv` and `ma-activity.csv` are two intermediate files with narrow audiences in the S&P Global tear-sheet skill (GitHub repository anthropics/financial-services), which saves retrieved data to disk before producing a tear sheet. `/tmp/tear-sheet/consensus.csv` has the columns `metric,fy_year,value,source` and is used only for Equity Research tear sheets. `/tmp/tear-sheet/ma-activity.csv` has the columns `date,target,deal_value,type,rationale,source` and is used only for IB/M&A (investment banking) and Corp Dev (corporate development) tear sheets.